Only three kinds of object can be permanently deleted through Anthropic's review role in a Claude Platform customer's Enterprise Frontier Safeguards (EFS) S3 bucket: review cases, review summaries and review notices. They live under `review-cases/*`, `review-summaries/*` and `review-notices/*`. A session that does this work has exactly two S3 actions, `s3:ListBucketVersions` to find versions in those prefixes and `s3:DeleteObjectVersion` to remove them. Both are conditioned on the source identity that names the session's job, and the required value is `anthropic-efs-review-removal`.